# Questions about MCP, agents, and inference in "Claude with Amazon Bedrock"

**Who is this Claude Academy course written for?**
"Claude with Amazon Bedrock" addresses developers who want to add AI features to their apps.

**Does a course about Bedrock teach the Model Context Protocol?**
Yes. A module of 12 lessons is devoted to it. The Model Context Protocol (MCP) is presented there as the protocol for building modular AI applications. Learners define custom tools and resources, implement both MCP servers and MCP clients, and handle the full integration lifecycle. A listed outcome is implementing MCP to define tools, resources, and prompts in client applications.

**What does the "Agents" module contain?**
Its 7 lessons show two Anthropic tools in action. Claude Code accelerates development workflows, and Computer Use automates UI (user interface) interactions. MCP integration patterns are part of this module as well, so MCP appears in two places in the course.

**What will I learn to do with Claude Code?**
The course teaches using Claude Code for automated debugging and task execution.

**Which of the two agent tools relates to my need?**
If the goal is speeding up development work such as debugging, look at the Claude Code material. If the goal is automating interactions with a user interface, look at the Computer Use material.

**Is there anything on tuning the requests themselves?**
Optimizing inference, meaning the generation of model responses, is one of the outcomes. Three techniques are named for it: streaming, temperature control, and structured data extraction.